**Detecting that a Zoom cobrowse session was terminated**

Termination of a session is something that Zoom Cobrowse SDK code can listen for with a callback that has an empty parameter list. The example below comes from the API reference in the Zoom plugin's `cobrowse-sdk` skill, in Anthropic's `knowledge-work-plugins` repository, and uses `cobrowse`, the object created by `new ZoomCobrowse(config)`:

```javascript
cobrowse.on('sessionEnded', () => {
  // Session terminated
});
```

The name to pass to `cobrowse.on` for this purpose is `sessionEnded`.